Started, failed or finished successfully: a background tool call in Anthropic's Python async tool loop for the Claude Messages API gets reported in one of these three ways. Work that has begun and isn't done is marked `"running"`. A missing `package` input or an exception from the test run is marked `"failed"`. Success carries no marker. The key that holds these values in the `tool_result` block is `status`, and the successful form below omits it.

```python
{
    "type": "tool_result",
    "tool_use_id": tool_use_id,
    "content": future.result(),
}
```